# Questions about direct messages in Claude Tag

These answers cover one-to-one Slack direct messages between Claude and members who have connected a Claude account. Claude Tag is Claude in Slack, managed at `claude.ai/admin-settings/claude-tag`.

**How does an admin stop these direct messages?**
On the Claude Tag admin settings page, click **Edit** on the **Direct messages** row and turn off **Allow direct messages**. Members who haven't connected an account are handled by a separate procedure.

**Is there one switch that stops channels and direct messages together?**
Yes. **Enable Claude Tag in Slack**, at the top of the same page, turns Claude off for the whole organization, direct messages included. The Team plan's **Respond in channels** switch on the **Slack** page does not touch direct messages from connected members.

**Do direct messages end when the workspace is disconnected?**
Not at the same instant as channel replies. They run on the member's own account, so they continue for a time. Disconnecting also starts an irreversible background deletion of the workspace's Claude data, and direct messages stop working once that deletion removes the link between the member's Slack and Claude accounts.

**Can a member get them back after that?**
A member who reconnects their Claude account can use direct messages again, provided the Claude app is still installed in Slack.

**What happens to a routine that was set up in a direct message?**
It keeps running after the disconnect, because a routine created in a one-to-one direct message with Claude belongs to the account of the person who set it up. Routines created in the workspace's channels are treated differently: they are part of the data that the disconnect deletes.